After taking over a Claude organization from a colleague who left no notes, an IT manager finds a HIPAA configuration already in place and wants to reconstruct how it was set up.

Three activity types in Anthropic's Compliance API feed (`GET /v1/compliance/activities`) mark the steps. `org_hipaa_self_serve_enabled` means a primary owner accepted the Business Associate Agreement and enabled the HIPAA configuration through the self-serve flow. `org_hipaa_full_configuration_enabled` means the unified HIPAA configuration was enabled, which extends the configuration to unified Claude, Claude Code cloud sessions and other cloud features. `org_hipaa_artifacts_terms_accepted` means an owner accepted the terms for using artifacts with the HIPAA configuration enabled. He passes all three as `activity_types[]` values:

```http
GET /v1/compliance/activities?activity_types[]=org_hipaa_self_serve_enabled&activity_types[]=org_hipaa_full_configuration_enabled&activity_types[]=org_hipaa_artifacts_terms_accepted
```

This filter cannot be combined with `exclude_activity_types[]`.